A property-rental chatbot with a 3K-token prompt moved from Claude Sonnet 4.6 to Claude Haiku 4.5, and its savings on repeated input vanished with no error message. The code was otherwise untouched.

Claude API prompt caching requires the prefix marked with `cache_control` to reach a minimum length, and that minimum doesn't move in one direction across model generations. A 3K-token prompt caches on Claude Opus 5, Opus 4.8 and Sonnet 4.6. It silently won't on Opus 4.6 or Haiku 4.5, where the minimum is 4096 tokens.

A switch can also help. Claude Opus 5 halves the Opus 4.8 minimum from 1024 to 512 tokens, so marked prompts that were too short before start creating cache entries with no code change. Before any model swap, the team should compare its prefix length with the target model's minimum.